# How to get a GitHub pull request ready for a Claude Code watch

`/ship` in Claude Code opens a pull request and reviews your change. Claude then keeps working on the pull request from your session, and this ongoing work is called a watch. `/steward` starts a watch on a pull request that's already open. Go through these checks when a watch on GitHub doesn't start.

1. **Check the tools.** The watch needs `gh`, the GitHub CLI, installed and signed in, and it needs `git commit` and `git push`. If you see `this gh is too old for a watch`, update the GitHub CLI to 2.63 or later, then type `/steward`.
2. **Check the platform.** On native Windows, no watch can start when Git for Windows is missing or Claude Code is older than v2.1.339.
3. **Check the author.** A GitHub pull request that someone else opened can't be watched. Here, and in the Windows cases, `/ship` can still review your change.
4. **Read any message about a deny rule.** A rule that forbids a command the watch needs, such as `git push`, blocks the start. Claude names the command and the settings that hold the rule. Remove it there only if whoever set it agrees. For a rule in managed settings, ask your administrator.
5. **Read any message about a hook.** A watch doesn't start where the project sets a hook that could approve commands, for example a `PreToolUse` or `PermissionRequest` hook on shell commands in the checkout's `.claude/settings.json`. The message names the file and says what to change.

After the fix, type `/ship` if the message says to run it again or your branch has no pull request. Otherwise, `/steward` starts the watch with no second review. Include any base branch that you named before.